# Decision guide: which Claude Code hook gets the result you want

Hooks are handlers that Claude Code runs at set points in a session. The events around subagents and notifications differ in what they can stop and in who reads the text they return.

| Goal | Hook | What to do |
| :- | :- | :- |
| Brief a subagent before its first prompt | `SubagentStart` | Return `hookSpecificOutput.additionalContext` |
| Prevent a subagent from being created | Not `SubagentStart` | This event can't block creation |
| Keep a finishing subagent working | `SubagentStop` | Return `decision: "block"` with a `reason`, or `additionalContext` |
| Inform the parent session after a foreground subagent returns | `PostToolUse` on the `Agent` tool | Add the context from that hook |
| Suppress or rewrite a notification | Not `Notification` | This event can't block or modify notifications |

Text from either subagent event lands in the subagent. At the start it is added to the subagent's context, and at the stop it reaches the subagent as it keeps running, the same way as for Stop hooks. When `SubagentStop` returns `additionalContext`, the `hookSpecificOutput` object must name the event:

```json
{
  "hookSpecificOutput": {
    "hookEventName": "SubagentStop",
    "additionalContext": "Run the test suite before finishing"
  }
}
```

For `Notification` hooks, Claude Code drops the `systemMessage` and `continue` fields and still emits `terminalSequence`.

The built-in `web-fetch` subagent changes the choice. Only `SubagentStart` and `SubagentStop` hooks from managed settings run for it. With a hook set elsewhere, match `WebFetch` in `PreToolUse` instead of the start event, and in `PostToolUse` instead of the stop event.